`references/interface-methods.md`, a reference file in the zoom-meeting-sdk-windows skill of the partner-built Zoom plugin (anthropics/knowledge-work-plugins), lists the virtual methods that the Zoom Windows Meeting SDK requires a developer to implement. The skill counts 6 for Auth, 9 for Meeting and 13 for Custom UI. The same file explains how to avoid abstract class errors, which the skill attributes to missing virtual method implementations.